Hundreds of developers at one early customer had received the bundle of Claude for Enterprise and the Claude Code coding agent by the time of Anthropic's August 20, 2025 announcement. The customer described it as their go-to pair programmer and claimed: "Its coding assistance consistently outperforms other agents, delivering superior results and value every day." Those words came from Artem Pikulin, Senior Manager of Machine Learning Operations at the compliance and security company Behavox.